# Claude for Google Workspace in Docs, Sheets, and Slides: A Comparison

Claude for Google Workspace is Anthropic's add-on for Google Docs, Sheets, and Slides, announced in public beta on October 6, 2026. In all three apps, Claude opens in a sidebar beside the file, so the user doesn't have to move between apps or browser tabs. It can read whichever file is open, see the current selection of text, cells, or slides, and edit the file directly. The kinds of work differ by app.

| | What Claude can produce or change | An additional ability |
|---|---|---|
| **Docs** | It can fix a sentence or restyle a heading in place, leaving the surrounding formatting untouched. | It can propose bigger rewrites as suggestion cards in the sidebar. |
| **Sheets** | It can write formulas, build pivot tables and native Sheets charts, and add new tabs. | It can pull a range into Python for joins or data cleaning and write the results back into the sheet. |
| **Slides** | It can build new slides from the deck's layouts and themes, so they match the rest of the deck. | It can check its work and flag problems. |

In Docs, each suggestion card highlights the passage it would change, and the user either applies or dismisses it. Anthropic's example request is to tighten the executive summary of a product requirements document and turn the next steps into a table, both of which Claude does directly in the doc.

The check in Slides follows the building step. Claude can flag elements that overlap, elements that run off the slide, and text that is hard to read.